Company policy at a cargo-bike courier firm says that every piece of infrastructure goes through a Terraform review. The Claude Platform resources behind its dispatch assistant are the one exception, tracked in a spreadsheet because they were set up before the rule existed.

Claude Platform has a Terraform integration, documented among its SDKs, and it can import existing resources. Terraform is a tool that manages infrastructure from configuration files, and importing brings something that already exists under its management. The spreadsheet entries are candidates for that import.

After installation and authentication, two points need checking per resource. Each kind of resource requires particular credentials, so the engineer should confirm what every kind needs. Each resource also has its own behavior under Terraform, which is worth reading before the import.